The Unsplash plugin for Claude has four bookmark tools: `add_asset_to_bookmarks`, `get_bookmarks`, `delete_asset_from_bookmarks` and `delete_bookmarks`. They are among the 23 tools named on the plugin's Claude marketplace listing at claude.com/marketplace/plugins/unsplash. One of the plugin's collection tools, `create_collection_from_bookmarks`, also mentions bookmarks in its name. The listing describes the plugin as a way to find and use high-quality, free images from Unsplash.